**Q: Last night's Qase run came back with a lot of failures. What would Quality Supervisor actually do with them?**

The Quality Supervisor plugin in the Claude marketplace has a component for this, `triaging-test-failures`, which triages the failures in a Qase test run. Its listing describes three actions:

- It clusters the failures by error signature, grouping those that show the same error.
- It separates real product bugs from automation, environment and flaky noise.
- It files defects.

Filing defects is part of the listed behavior, so the component's work goes beyond sorting the failures into groups.